An integration developer at a private-equity firm has deployed two agents from Anthropic's anthropics/financial-services repository as Claude Managed Agents. Now one needs to pass work to the other, and he is searching for the setting that connects them.

In these templates, named agents never call each other directly. When one agent needs another, it emits a `handoff_request` in its output. Something outside the agents then routes that request as a new steering event, an instruction sent to the target agent's session. The router can be the repository's reference script, `scripts/orchestrate.py`, or the firm's own Temporal, Airflow or Guidewire event bus.

The reference script applies two checks: it hard-allowlists targets, and it schema-validates payloads. Its header comment sets out the threat model. His firm already runs Airflow, so he can route handoffs there or start with `orchestrate.py`.